**policy-monitor drafts a registry row for new use cases**

`policy-monitor`, a skill in the `ai-governance-legal` plugin (anthropics/claude-for-legal), checks in direct query mode whether a proposed AI use case appears in the use case registry. If it does not, the output drafts a row giving the use case, a status of Approved or Conditional, and the conditions. The row is meant for the Use case registry in `~/.claude/plugins/config/claude-for-legal/ai-governance-legal/CLAUDE.md`, and a human reviews it before it is added.

```
| [use case] | [Approved/Conditional] | [conditions] | — |
```